Keeping a cache of Claude Managed Agents resources fresh by webhook depends on knowing which changes are announced. Renaming or reconfiguring a session is reported as `session.updated`, and editing a scheduled deployment's properties, such as its schedule, is reported as `deployment.updated`. Two resources have stricter rules. An environment update counts only if some field actually changed, which is the condition for `environment.updated`. An agent update counts only if it published a new version, which is the condition for `agent.updated`; other agent updates send nothing.